# Code review: cache markers in a browser use agent on the Claude API

The change under review adds prompt caching to an agent that has the browser use toolset and an `mcp_toolset`. Prompt caching reuses an unchanged request prefix up to a breakpoint, which is set with this field:

```json
"cache_control": { "type": "ephemeral" }
```

**Comment 1: marker inside `configs`.** The patch puts the field in the `configs` entry of one browser use member. The Claude API doesn't accept it there, because all members of the toolset load as one definition. Move it to the toolset entry, which places the breakpoint after the toolset's definition. The computer use toolset follows the same rule.

**Comment 2: guessing the last MCP tool.** The patch description proposes finding the final tool of the MCP toolset and marking it. We don't control ordering inside that set. Marking the `mcp_toolset` entry is enough, as the API attaches the breakpoint to the last tool after expansion.

**Comment 3: a marker on every batch result.** The loop stamps all three `tool_result` blocks of one batch action. The API accepts these markers, but each takes effect at the end of the batch, so we get one effective breakpoint while spending three of the four that a request allows. Keep at most one per turn.

**Comment 4: request fields that vary.** The patch switches `tool_choice` between turns and sometimes sends a request with no images after one that had them. Either change invalidates the messages cache, and so would changing `disable_parallel_tool_use`. If `tool_choice` has to vary mid-conversation, consider setting breakpoints ahead of the point where it changes.